Vibecode runs Claude Code programmatically under the hood, where it serves as the complete engine of the app-building experience. According to Anthropic's case study, the model handles React Native/Expo code generation with production-ready front-end code; backend creation for APIs, databases, and authentication; multi-file code orchestration across complex project architectures; and tool-based workflows optimized for mobile interaction. Users describe what they want in plain language, and Claude translates the description into a working mobile application.